The need for user profiles on the Claude API comes down to one question: who are the requests for? User profiles let Anthropic tell apart the traffic of end customers, the customers who use Claude through an organization's product or platform, so that a restriction or a ban can apply to one profile. When only the organization's own company uses Claude, user profiles are not needed.